Getting an iPhone or Mac app talking to the Claude API again after its App Attest registration was revoked requires a change to the app itself. The old registration can't be switched back on, because revocation is permanent. The developer creates another app integration in the Claude Console, copies its `clid_...` client ID from the **Overview** tab, and updates the app to pass that ID to `.appAttest(clientID:)` in place of the old one.